**Illinois and federal civil deadlines compared in the legal-clinic plugin**

Claude for Law School Clinics, a plugin in Anthropic's claude-for-legal repository, keeps typical deadline ranges called plausibility bands. Its Illinois file, `IL.md`, holds two tables: an Illinois table of unfilled placeholders and a federal table that is always loaded alongside any state's table and already contains ranges. The Illinois figures below are hints that a supervisor must confirm. FRCP and FRAP are the Federal Rules of Civil and Appellate Procedure.

| Step | Illinois (placeholder hint) | Federal (range given) |
|---|---|---|
| Answer to a complaint | Typically about 30 days after service; 735 ILCS 5/2-602 | About 21 days after service, 60 or 90 if service is waived; FRCP 12(a), confirmed by service method |
| Civil notice of appeal | Typically about 30 days after final judgment; Illinois Supreme Court Rule 303(a) | About 30 days after entry of judgment, or 60 days if the United States is a party; FRAP 4(a)(1)(A) |
| Counting the days | 735 ILCS 5/1-109, Supreme Court Rule 12 for service-method extensions, and the handling circuit court's local rules | FRCP 6(a) and 6(d) |

The two answer windows differ, while the appeal windows look alike unless the United States is a party to the federal case.

Two further federal rows concern civil procedure. A motion to dismiss or other Rule 12 motion under FRCP 12(b) is filed in lieu of an answer and shares the answer's window. Service of process under FRCP 4(m) falls 90 days after the complaint is filed, and the court may extend that period.

According to the file, computation-of-time rules apply to every entry in either table.